**`log_level` and `shutdown_timeout`**

`log_level` controls the logging verbosity of the MCP tunnel proxy on Claude Platform (research preview). It takes `debug`, `info`, `warn` or `error`, and defaults to `info`. `shutdown_timeout` sets how long the proxy waits for in-flight requests during graceful shutdown, with a default of `30s`. Both fields are optional. Written out explicitly, the defaults look like this:

```yaml
log_level: info
shutdown_timeout: 30s
```